# Worked example: Claude Tag ignores a shared channel's instructions

An admin adds a repository and custom instructions to the Slack channel `#launch` in Claude Tag, the Claude app that answers mentions in Slack. The channel is shared between an Engineering workspace and a Marketing workspace, and both belong to the same Claude organization.

**First mention.** Priya mentions Claude, which posts a notice in the thread that begins:

> This channel is open to more than one Slack workspace, so Claude uses your organization's default settings here, not workspace- or channel-specific ones.

Claude then answers her request. The message is a notice rather than a refusal, and nothing is broken.

**What Claude had to work with.** In a channel shared across workspaces of one Claude organization, Claude uses only the access and settings on the **Slack** page of the admin settings, which apply in every workspace. The repository and instructions added to `#launch` don't apply. Neither do bundles, access, instructions or memory added to a workspace.

**A week later.** Marco mentions Claude and sees no notice, so he assumes the channel's instructions have taken effect. They haven't. Claude posts the notice about once a month in each such channel, not on every reply, and replies without it run under the same defaults.

**Two ways forward.** The team can move the work to a channel that belongs to Engineering alone, where requests use that channel's own repositories, connectors and instructions, and the notice doesn't appear. Or it can stay in `#launch` and add what the channel needs on the **Slack** page, where it applies in every workspace.